**How to get an Excel-ready earnings brief from Claude Cowork**

These steps take you from an earnings release to a brief that you can act on in your workbook.

1. **Set up.** In Claude Cowork, attach the portfolio folder that holds your financial model and enable the S&P Global connector. Make sure the Claude for Excel and PowerPoint add-in is installed, because the cell edits and slide builds happen there.

2. **Write a prompt that lists the steps.** For a company called ACME, it could read:

```
ACME just jumped 8% after hours — what's driving this? I need to update my model and build a page for tomorrow's PM meeting.

Steps:
- Pull the earnings release and call transcript from S&P
- Read my model in the folder and flag where my forecast was off
- Tell me which assumptions the transcript doesn't support
- Give me a brief I can take into Excel — cell refs, what to change, why

Show me the flags before I touch anything.
```

3. **Read the brief.** Cowork's brief covers what moved the stock, where your forecast was off, and the exact cells to look at once the workbook is open. A cell reference such as Assumptions!C7 names the sheet and the cell.

4. **Ask for a short version.** Finish the Cowork session by requesting a one-paragraph brief that includes the cell references. That paragraph is tighter than scrolling back through the chat for what you need.

5. **Paste it into Excel.** Open the workbook and paste the paragraph into the Claude for Excel sidebar to begin working on the flagged cells.